**Tool calls refused with no prompt after you stepped away**

When tool calls are being refused and Claude Code no longer asks you about them, a missed timer may be the cause. To see prompts again, send Claude a message. The behavior belongs to Code Mode, the experimental feature where Claude's JavaScript makes the tool calls. With no IDE connected, one unanswered timed prompt refuses its own call, and every later call that would have been timed is then refused silently. The timer is the countdown on the permission prompt, for example:

```text
Claude Code will automatically block this request in 1:59, to avoid holding up an unattended session
```